**Briefing: the On-Call Kit and its fictional incident threads**

The On-Call Kit (`anthropics/oncall-kit` on GitHub) puts Claude in a team's incident channel. According to its README, Claude investigates when an alert fires and posts a first-pass diagnosis with a link behind every claim; a human decides what to do, and Claude then watches the fix land and records what was learned. The README calls the repository a reference implementation that is not maintained and not accepting contributions. It also says teams do not write playbooks from scratch, because setup drafts them from the team's own incident history, including alert threads.

Alongside the playbooks and templates, the repository ships test fixtures. The directory `test-fixtures/corpus/threads/` holds incident threads such as `INC-2017.md`, which is marked "FICTIONAL — test fixture" in its title, is dated 2026-06-04, and carries an Apache-2.0 license header.

That thread is formatted as a conversation rather than a postmortem report. It opens with a bot announcing an alert:

```
**alerts-bot** [2026-06-04 13:31] 🔔 `mq-depth` firing — see #ci-alerts.
```

A fictional responder, Mel Ortiz, then narrates the work message by message. Her or his opening guess, slow upstream CI, is ruled out because pipeline durations look normal. The investigation moves to the coordinator's logs and to recent deploys. Ortiz names the root cause as depth growth from a mass-retry storm after an infrastructure blip, and the fix as "paused retries; drained." The final message, stamped +38m, reports that metrics have returned to baseline and closes the incident.